Yusuf, an accessibility consultant, finds that his screen reader skips part of Claude Code's output in one particular terminal application, even with the plain-text screen reader mode switched on through `claude --ax-screen-reader`. He has written the symptom down and wants to know where to report it.

Problems with a screen reader or terminal in Claude Code are reported as issues in the Claude Code GitHub repository, at https://github.com/anthropics/claude-code/issues. Yusuf should mention his screen reader in the issue's title. The report should also list these details:

- his operating system
- his terminal application
- the name of his screen reader and its version